**Model access in every region for Bedrock runs**

Before running the Claude Code Base Action (`anthropics/claude-code-base-action@beta`) on Amazon Bedrock, a user may need model access in several regions. The action's README says that access to the Claude models must be requested and granted in all regions that the relevant profile uses. The condition applies to certain models only: those that AWS Bedrock automatically serves through cross-region inference profiles.